To learn which limit is blocking, or is closest to blocking, calls to Security posture in the Compliance API, read the rate-limit headers on the response. After a refusal they show the limit responsible, either the shared per-parent-organization limit or the lower one belonging to the endpoint. Otherwise they show whichever has the smaller remaining count. The values arrive in `anthropic-ratelimit-requests-limit`, `anthropic-ratelimit-requests-remaining` and `anthropic-ratelimit-requests-reset`.